# Welcome memo: what the request layer does for EFS customers

To the engineer joining the team that sends customer traffic to Claude,

Our platform offers Enterprise Frontier Safeguards (EFS), and each onboarded customer has a user profile, the record that Anthropic approves for EFS. You will own four rules.

**Identify the customer on every call.** Put the customer's user profile ID in the `anthropic-user-profile-id` header on each request made for them. The header is only half the job, because the request also has to travel through the right workspace.

**For EFS customers, ask who holds the bucket.** When we hold it, use the workspace with EFS on. When the customer holds their own bucket, use that customer's linked workspace.

**Know the three routes outside EFS.** Some customers get zero data retention (ZDR) instead of EFS, and their requests use the workspace for ZDR traffic. Customers who have neither program use the workspace without EFS. Anything we run for our own use goes through our internal organization and carries no user profile ID at all.

**Keep the pairing log.** Whenever a response has a message ID of the form `msg_...`, write that ID down together with the user profile ID. If a Safety Case or an Access Transparency record comes up later, this log can help us work out which customer it belongs to.

One prohibition sits above the routing rules: protected health information is never sent to a workspace with EFS on.